The uplift stage of the Code Modernization plugin has four artifacts: `DELTA_CATALOG.md`, `BASELINE.md`, `PLAYBOOK.md` and `modernized/$system-uplifted/UPLIFT_NOTES.md`, where `$system` is the system's name. For each unit, the uplift notes show whether it builds on the target and whether the baseline was reproduced. `PLAYBOOK.md` also acts as a gate: when it is absent, the pilot has not happened, and the fan-out to the remaining work must not happen either.